Starting the model's answer for it, for example by placing an opening brace at the front of the reply to nudge the output toward JSON, is risky with `claude-sonnet-5-6`. Claude Sonnet 5.6 can answer such a request with a 400 error. To look for breaking patterns in a project without changing any files, Anthropic suggests this prompt to Claude:

```text
/claude-api list what breaks moving to claude-sonnet-5-6. Don’t edit code.
```

The technique of pre-writing part of the reply is called prefill, and it is one of the settings flagged under "Request requirements" in the model's migration guide.